A teacher who wants to edit differentiated handouts inside Claude and then print them from an exported PDF is served by a single Design canvas for the lesson, filled with US-Letter pages. This route applies on one condition: step 5b of the skill must have found a Design type to create the canvas from. The instructions for it are in `rendering/claude-artifact.md`, part of the `k12-lesson-differentiation` skill in Anthropic's k12-teacher-skills GitHub repository.